**Q: I tried the Claude Code HIPAA sample settings in our dev container and Claude Code started normally. So the sandbox is fine in there?**

Startup doesn't show that. In a container that lacks the privileges the sandbox needs, such as a dev container, Claude Code usually still starts, so check a command instead. While `sandbox.enableWeakerNestedSandbox` is `false`, every sandboxed command in such a container fails with a `bwrap` error about mounting `/proc`, and `allowUnsandboxedCommands: false` leaves no fallback.

The fix given by the HIPAA settings example in the anthropics/claude-code repository is to deploy a copy of the settings in those containers with `sandbox.enableWeakerNestedSandbox` set to `true`. Read what the weaker mode gives up before you do so.